An on-call engineer at an aquarium-care app is drafting a runbook for one complaint: backup models are configured on `claude-sonnet-5-6`, yet a user was still declined.

With server-side fallback (beta on the Claude API and on Claude Models on Google Cloud (Anthropic managed), header `server-side-fallback-2026-07-01`), the evidence sits in the response's `stop_details` and `usage.iterations`. The runbook checks the causes from most to least likely:

1. A fallback model ran and refused as well.
2. The recommended model was overloaded or rate limited.
3. The refusal falls in an excluded category.
4. The request set `"default"`, and no recommended model was accessible.
5. The request was on a message thread, where a fallback model can be skipped.
6. The request carried a schema.
7. The refusal came while a tool call was streaming.